# Configuration Review: SCIM Provisioning for Claude in Microsoft Entra ID

An administrator on a Claude Enterprise plan submitted this summary of SCIM provisioning settings for the Claude application in Microsoft Entra ID. SCIM is available only on Enterprise plans and eligible Console organizations.

| Item | Submitted state |
|---|---|
| Provisioning Mode | Automatic |
| Tenant URL and Secret Token | Blank, planning to ask Support |
| Test Connection | Not run |
| SSO email claim | `user.mail` |
| SCIM email mapping | A different attribute |
| Provisioning Status | Not yet On |

**Provisioning Mode:** Automatic is the right setting. It is reached through **Provisioning → Get Started**.

**Credentials:** Support does not provide these. The SCIM credentials, like the Entity ID and Reply URL (ACS URL), come from the WorkOS setup flow in Claude's Identity and access settings. Team and Enterprise plans open it at claude.ai/admin-settings/identity, and Console organizations at platform.claude.com/settings/identity. Enter the Tenant URL and Secret Token, then click **Test Connection**.

**Email mapping:** This needs to be fixed. The single sign-on (SSO) email claim and the SCIM email must use an identical attribute, and mismatches cause more login failures than anything else. Under **Mappings**, point the email attribute to `user.mail` so that it matches the claim.

**Provisioning Status:** Set it to **On** and save once the mapping is corrected.

**Verification:** The summary has no test plan. Trigger a provisioning cycle and confirm that people show up in Claude's admin settings. A test user should also complete an SSO login and arrive in the organization's workspace.